**When Zoom enforces minimum SDK versions**

Four times a year, on the first weekend of February, May, August and November, Zoom enforces its minimum SDK versions. That quarterly schedule is reported by the Contact Center runbook in the partner-built Zoom plugin, part of Anthropic's knowledge-work-plugins repository. The same runbook cautions that names and signatures can drift, so a team shipping a Zoom Contact Center integration should look at the docs and changelog again ahead of each release.